An in-house lawyer has just installed a contracts assistant and wants to feed it a vendor agreement right away. She wonders whether anything has to happen first.

Something does. The Commercial Counsel Plugin (`commercial-legal`) in Anthropic's GitHub repository anthropics/claude-for-legal includes a skill named cold-start-interview, and its description calls it "the only skill that should run on a fresh install." The skill interviews a commercial contracts team to learn its practice and then writes a team practice profile, a document describing how that team works. It comes first because every other skill in the plugin reads that profile before it does anything. She starts it with this command:

```
/commercial-legal:cold-start-interview
```

The plugin's README describes the interview as conversational and about ten minutes long.